The `/pre-meeting` skill of Anthropic's Claude for Financial Advisors plugin gathers data in two stages. The sources listed ahead of portfolio analytics, such as email and the plan snapshot, are dispatched in one message as read-only `source-extract` subagents. Portfolio analytics and risk (for example BlackRock Advisor Center) then runs separately, with Claude doing the work itself once that parallel pull is back. This step needs the holdings that were returned, can ask the advisor questions and can save a portfolio. A read-only subagent handed it returns `PARTIAL` with the analytics silently missing.